A bakery owner has a year of order records and wants an assistant that can compute the totals, not just hand her a script to run somewhere else. Anthropic addressed this kind of need on October 24, 2024, when it introduced the analysis tool, a feature built into Claude.ai. The tool enabled Claude to write JavaScript code and then run it. With code running inside the conversation, Claude could process data, conduct analysis and produce real-time insights. For the bakery owner, that meant uploading her records to Claude.ai and having Claude do the computation there. In an update dated November 5, 2025, Anthropic said the analysis tool was being replaced by more powerful code execution capabilities.